The `status` column is an addition to the nf-core/sarek samplesheet (the CSV that lists input samples) that marks each sample as tumor or normal. A value of 0 means normal and 1 means tumor:

```csv
patient,sample,lane,fastq_1,fastq_2,status
patient1,tumor,L001,tumor_R1.fq.gz,tumor_R2.fq.gz,1
patient1,normal,L001,normal_R1.fq.gz,normal_R2.fq.gz,0
```

In the sarek 3.7.1 reference of Anthropic's Bio-Research plugin, this column is also the thing to check when the somatic caller Mutect2 returns no variants, since the fix is to verify the tumor/normal pairing.